**Q: What does `"transparency_log_leaf_index": 41` mean on an `anthropic_access` event, and why do some events lack it?**

That integer is the event's position in your organization's transparency log (beta), the append-only, signed record to which Anthropic commits Access Transparency events. Counting starts at zero, so 41 denotes the 42nd position.

An `anthropic_access` activity on the Compliance API Activity Feed includes `transparency_log_leaf_index` whenever the event has a leaf, meaning an entry in that log. Without a leaf, the field is absent. The log receives each event recorded after your organization's log is created. When parsing, check for the field's presence explicitly, because `0` is a valid index that refers to the first position.